Loading a large file once and then running several analyses on it is possible in Claude Science, because data remains in memory between steps as Claude works. This isn't permanent: an idle chat may have its in-memory data cleared, after which Claude can reload it. Running code on your own computer keeps the data loaded for a longer time.